`CMA_STORE__DATABASE_URL` (file key `store.database_url`) does double duty on a self-hosted Claude Managed Agents server with `store.backend: postgres`. It is the main PostgreSQL connection string, and it is also the default for three optional ones:

| Setting | Used for |
| --- | --- |
| `store.control_database_url` | The server's own upkeep connections, such as its heartbeat |
| `store.listen_database_url` | The one connection that listens for notifications |
| `store.migrate_database_url` | The server's `migrate` command |

The connections in the last two rows can't be carried by a connection pooler in transaction mode.